Late in the semester, a professor supervising a busy housing clinic decides her students have written enough routine letters from scratch and would now learn more by editing a draft. The `client-letter` skill in the legal-clinic plugin of Anthropic's anthropics/claude-for-legal repository has a mode for that. The skill reads a `pedagogy_posture` setting from the supervisor guide for the practice area, at `~/.claude/plugins/config/claude-for-legal/legal-clinic/guides/<practice-area>.md`. When the posture is `assist`, the skill tells Claude to produce the letter and flag items for student review. The student then edits the draft and learns by reviewing it. This differs from the default `guide` posture, where the student drafts each section first, and from `teach`, where Claude doesn't produce the letter at all.